Each skill in the Fastly Agent Toolkit, a Claude marketplace plugin made by Fastly, provides curated reference documentation that a coding agent consults when working on Fastly projects. According to Fastly's listing, this documentation helps the agent avoid common pitfalls such as VCL scope violations, incorrect Vary header placement, missing `local_server` configuration and deprecated syntax.